**The key is in the file, yet nothing changed**

Noor pushed a managed settings file to her agency's Macs with the opt-in that lets Claude Desktop hand Claude apps gateway policy to the Claude Code sessions it launches. The Macs also carry a managed-preferences plist with a Claude Code policy key, and the opt-in seems to be ignored.

Claude Code reads `parentSettingsBehavior` only from the selected managed settings source, and a plist outranks the file. Adding any policy key to a source can make it the selected one. For that reason Noor shouldn't copy `parentSettingsBehavior` over alone. She keeps the full snippet in the managed settings file and mirrors all three keys into the plist:

```json
{
  "forceLoginMethod": "gateway",
  "forceLoginGatewayUrl": "https://claude-gateway.internal.example.com",
  "parentSettingsBehavior": "merge"
}
```

The same mirroring applies to any client-side source that outranks the file.